Working with files, searching a project, executing commands, and reaching the web need no added setup in Claude Code, because built-in tools handle them and cover most coding work. Other goals go past those tools, such as teaching Claude your project's knowledge, linking it to an outside service, or automating a workflow. Claude Code meets those goals through its extension layer, whose members are CLAUDE.md, output styles, skills, code intelligence, MCP, subagents, dynamic workflows, cross-session messaging, hooks, plugins, and marketplaces.